Horizontal scaling became possible once state moved out of the workers that record test results. Each stateless listener worker takes whatever result arrives and appends it to a journal kept in an in-memory data store. Every few seconds a small, separate consumer process condenses that journal into history for each test, which the test-picking selector reads quickly. Anthropic's team adopted this architecture on Claude's advice when it rebuilt its test selection service.